**Context editing is never a prefix change**

Context editing alters what Claude reads, not what you sent, and compaction at a token threshold works the same way. The prefix check, which models with preserved thinking such as Claude Opus 5.6 run on resent thinking blocks, compares what you sent. Neither feature therefore counts as a change or fails the check. On-demand compaction isn't covered by this rule: it has its own conditions that must be met for kept thinking to stay valid.